# Code review: a production telemetry script for Claude Code

A pull request proposes this launcher for a team that already exports Claude Code OpenTelemetry traces (beta):

```bash
export CLAUDE_CODE_ENABLE_TELEMETRY=1
export ENABLE_BETA_TRACING_DETAILED=1
export OTEL_LOG_TOOL_CONTENT=1
claude
```

The stated goals are hook timings, Edit patches, and readable failure messages.

**Line 2: remove it.** Detailed beta tracing, which is what produces `claude_code.hook` spans, also requires `BETA_TRACING_ENDPOINT`, and the two together change where logs and traces go. It is meant for debugging only, given its high export volume and content attributes that aren't in the stable span schema. An interactive `claude` session would need the organization allowlisted too, unlike Agent SDK or `-p` runs. For a debugging session, set the pair in the shell, user settings, or managed settings, as project and local settings ignore it.

**Line 3: not enough for patches.** Alone, it yields `tool.output` span events with Read's `content` and with `output`, which for Bash is stdout with stderr interleaved. The `diff`, `file_path`, and `bash_command` attributes, and Write's `content`, require `OTEL_LOG_TOOL_DETAILS` as well.

**Consequences of adding details.** The `claude_code.tool` span gains `file_path` (Read, Edit, Write), `full_command` (Bash), `skill_name` (Skill), and `subagent_type` (Agent or legacy Task). On `claude_code.tool.execution`, `error` switches from a category like `ShellError` to the full message. Alerts for spans with `success` equal to `false` should therefore group on `error_class` (Claude Code v2.1.268 or later), which keeps identifier-form categories such as `Error_ENOENT`.

Suggested version:

```bash
export CLAUDE_CODE_ENABLE_TELEMETRY=1
export OTEL_LOG_TOOL_CONTENT=1
export OTEL_LOG_TOOL_DETAILS=1
claude
```